**Q: So I was halfway through connecting QuickDesign to claude.ai and the whole thing fell over. What should I try?**

The quickdesign skill's MCP reference suggests two remedies for a failure partway through the connection flow. First, try once in an Incognito or private window, because browser extensions sometimes block third-party cookies. Second, clear the QuickDesign connector entry in claude.ai and add it again, because a stale token from a half-finished setup can stick around. To re-add it, go to Settings → Connectors, click "Add custom connector", paste `https://app.quickdesign.io/api/mcp`, leave authentication on OAuth and click Add, which starts the QuickDesign login and consent flow.